Staring at an empty `rubric.md`, a developer at a candle-making supply store has typed only "instructions should be clear." The shop wants an agent to write kit instructions, and its soy-wax starter leaflet is the one everybody agrees came out right.

That leaflet is the better starting point. An outcome in Claude Managed Agents (beta) requires a rubric, the markdown criteria that a grader uses to score the agent's work. Deriving it from an example often produces better results than writing criteria with no example to start from:

1. Give Claude the known-good artifact, here the leaflet.
2. Ask it to analyze what makes that content good.
3. Turn the analysis into a rubric of explicit, gradeable criteria, such as "Each step that involves heat states a temperature."

The finished markdown goes on the `user.define_outcome` event as inline text, or is uploaded through the Files API for reuse across sessions.